Lower latency and lower output token cost are available from the Claude API's advisor tool when shorter advice is good enough. Since June 2, 2026, a developer can put a ceiling on what the advisor model writes, and the ceiling applies to each call. It belongs in the advisor tool's own definition within the `tools` array, as a `max_tokens` parameter, so its path is `tools[].max_tokens`.